`invalid_grant` is not proof that a user unlinked an app. In Sign in with Claude, a beta service, a refresh gets this same error when the refresh token has expired or been replaced. A later sign-in with offline access (approval for the app to keep its access) ends the earlier tokens, so an app should store only the user's newest refresh token. The error code alone doesn't tell an unlink apart from an outdated token.